The `--admin` flag of `ant auth login`, the sign-in command of the `ant` CLI for Claude Platform, adds the `org:admin` scope to the scopes that a sign-in already requests. If this sign-in fails with `This organization doesn't allow signing in without an API key`, replace the flag with `--scope "org:admin"`:

```bash
ant auth login --profile admin --scope "org:admin"
```

A token obtained this way can manage your organization, but it cannot call Claude.